Help desk tickets pile up at a logistics company: a connector that IT distributes to Claude Desktop users fails at sign-in. The company runs a third-party (3P) deployment, and its Conditional Access policy lets in only managed devices, which blocks the connector's login.

Claude Desktop v1.25927.0, released on 2026-08-04, added `managedMcpServers[].oauth.authFlow` for third-party deployments. The setting sits under `oauth` in a connector's entry in `managedMcpServers`, the list of managed connectors. It lets that connector sign in through the operating system's Microsoft Entra account broker on Windows and macOS, so Conditional Access policies that require a managed device no longer block it. The IT team uses it on the affected connector's entry. One exception applies: devices without a broker keep using browser sign-in.